**Content that never produces a citation**

Enabling citations in the Claude API doesn't make everything in a request quotable. A detail written only in a document block's `title` is read by Claude but is never cited. A picture yields no quote, whether or not it is embedded in a PDF, and the same goes for a PDF that is a scan containing no text. One rule explains all three cases: citations draw only on text found in the document block's `source`.